**Recording a whole Zoom Video SDK session**

For recording an entire session's sound, the Zoom plugin's raw audio capture guide points to the mixed stream, in which every participant's audio is combined. The Zoom Video SDK for Windows hands that stream to the application through the delegate callback `onMixedAudioRawDataReceived(AudioRawData* data)`, which the guide rates best for this job. In the guide's example, the delegate forwards the data to `m_audioCapture`, an `AudioCapture` object that writes PCM to `audio.pcm`.

```cpp
void onMixedAudioRawDataReceived(AudioRawData* data) override {
    m_audioCapture->OnMixedAudio(data);
}
```